**What the Claude apps gateway container may do on ECS**

Calling Claude models on Amazon Bedrock is the sole permission that Claude apps gateway holds at runtime on ECS in the worked AWS example with a Bedrock upstream. Three actions express it:

```json
"Action": ["bedrock:InvokeModel", "bedrock:InvokeModelWithResponseStream", "bedrock:CountTokens"]
```

A policy containing those actions, saved as `bedrock-invoke.json`, is attached to a role reserved for the gateway:

```bash
aws iam put-role-policy --role-name claude-gateway-task \
  --policy-name bedrock-invoke --policy-document file://bedrock-invoke.json
```

That role is the ECS task role, named `claude-gateway-task`, and the service principal it trusts is `ecs-tasks.amazonaws.com`.